**Q: We push Claude Code policy through both server-managed settings and an MDM profile. Does Claude Code use one or both?**

That depends on the managed setting `managedSourcesBehavior`, which requires Claude Code v2.1.242 or later. It chooses between applying one managed source and combining every admin source your organization delivers. It takes one of two strings:

- `"first-wins"`, the default: the source that Claude Code selects supplies the policy. Lower sources contribute only the keys that Claude Code reads from every admin source.
- `"merge"`: every admin source you deliver contributes its keys, combined by rules that depend on the kind of key.

Choose `"merge"` only when developers can't create or edit an MDM policy or managed settings file on their machines, because lower sources can then add entries to the policy.